**Shared fields on Compliance API activity records**

`type`, `actor`, `id`, `created_at`, `organization_id` and `organization_uuid` are the fields that activity records such as `abuse_decision_received` and `account_deleted` share in the Claude Compliance API's `GET /v1/compliance/activities` response. The `type` names the activity and `actor` says who performed it. The `id` is a unique identifier like `activity_abcd1234`, and `created_at` is a date-time for when the activity occurred. `organization_id` gives the associated organization, while `organization_uuid` gives the UUID of the organization where it happened and is null when the activity is not tied to one.